**Telling an MCP client what format to expect**

Strings, JSON and binary data can all come back from a Model Context Protocol (MCP) resource, so clients benefit from a hint about the response format. Plain text is labeled `text/plain`, structured JSON is labeled `application/json`, and other formats take whichever valid MIME type fits. In the MCP Python SDK, the label goes in the `mime_type` parameter of `@mcp.resource()`:

```python
@mcp.resource(
    "docs://documents/{doc_id}",
    mime_type="text/plain"
)
def fetch_doc(doc_id: str) -> str:
    if doc_id not in docs:
        raise ValueError(f"Doc with id {doc_id} not found")
    return docs[doc_id]
```

`docs` here maps document IDs to their text.